**I have a security concern that's specific to the Model Context Protocol, but there are so many community groups. Where do I even start?**

Start with the MCP Security Interest Group, usually shortened to Security IG. It is an Interest Group of the Model Context Protocol (MCP) community and serves as the first stop for MCP-specific security topics. The group vets three kinds of input: incoming threats, security-relevant proposals and disclosure questions. Once an item is validated, the Security IG routes the work to whichever Working Group or SEP (an MCP proposal, such as SEP-1913) owns it. You don't need to work out the owner in advance, because that routing is the group's job. You can reach the group in the `#security-ig` channel on the MCP Contributors Discord.